**Killed a background session. Is its worktree locked forever now?**

Terse version: Claude Code background session, process killed, worktree still locked. Permanent?

No. Claude Code locks the worktree of a backgrounded session with `git worktree lock` while the session runs, but its periodic sweep, which cleans up old subagent and background-session worktrees, also handles stale locks. If Claude Code set the lock for a session and that session's process has exited, the sweep releases it, so a killed session doesn't strand a locked worktree.

Locks of your own are treated differently. If you ran `git worktree lock` yourself, the sweep will never release that lock.